**single-cell-rna-qc: reviewing the plots**

The single-cell-rna-qc skill, part of the bio-research plugin in Anthropic's knowledge-work-plugins repository, tells Claude to always review the plots made before and after filtering. The check is whether the filtering of the single-cell RNA-seq data makes biological sense. The skill's quality control (QC) script is run like this:

```bash
python3 scripts/qc_analysis.py input.h5ad
```

Among its outputs are `qc_metrics_before_filtering.png`, with pre-filtering visualizations, and `qc_metrics_after_filtering.png`, with post-filtering quality metrics.